**Unescaped characters in Vertex AI request bodies (C# SDK)**

Someone comparing request bodies across Anthropic C# SDK releases may notice that backticks, `'`, `&`, `>`, `<`, `+` and most (not all) non-ASCII text are no longer written as `\uXXXX` escapes. The meaning of the JSON did not change. This difference came from an improvement that cut memory allocation when sending large images and PDFs to Claude on Vertex AI, released on 2026-12-09 in Anthropic.Vertex 1.0.6.